**Q: The Zoom RTMS start webhook already includes a `signature`. Does that mean I can use it rather than generating my own? And what are the other main fields for?**

It does. The Zoom plugin in Anthropic's knowledge-work-plugins repository describes `signature` as a pre-computed auth signature that serves as an alternative to generating one yourself.

Its RTMS webhooks reference defines three other payload fields. `rtms_stream_id` is the unique identifier of the stream. `server_urls` is the URL of the WebSocket signaling server, for example `wss://rtms-sjc1.zoom.us/...`. `meeting_uuid` is the meeting's unique identifier, and it is needed for the signature. Video SDK sessions are the exception on that last field, since their payloads and HMAC signature use `session_id` in place of `meeting_uuid`.